When a Slack channel should behave as its workspace and organization dictate, no change to that channel's setting is needed. The value comes down from the workspace and from the Slack defaults that an organization owner configures in claude.ai. This default is the inheritance of Claude Tag settings, the options for whether Claude is on and how it acts. It applies to channels managed with the beta, Claude Enterprise-only Claude Tag API.